**A source that is allowed by name and plugins but blocked by name**

For one Claude Code marketplace source type, passing the allowlist takes two matches: the entry's `name` must equal the one in `strictKnownMarketplaces`, and its `plugins` must be identical as well. Being stopped by the blocklist takes one match, because `blockedMarketplaces` compares the `name`. The object has a third field, `owner`, alongside those two. This type is the `settings` marketplace source.